**Which email-agent feature fits an inbox automation need**

Someone extending the email-agent demo from Anthropic's claude-agent-sdk-demos repository may want to catch an urgent message from their boss, archive newsletters automatically, send a notification when something happens, or produce a summary every day. They may also want a workflow that starts when an email matches a pattern, or handling that depends on complex conditions. All of these needs, from proactive monitoring to scheduled actions, are met by writing a listener, a TypeScript script that runs in response to an event.